`PeekMessage()` is the Windows call at the center of the Zoom plugin's fix for authentication timeouts in the Zoom Meeting SDK for Windows. The plugin's checklist, in Anthropic's knowledge-work-plugins repository, says to use it with the `PM_REMOVE` flag and to call `TranslateMessage()` and `DispatchMessage()` for each message. The loop belongs in two places: the authentication wait and the main event loop.

```cpp
MSG msg;
while (PeekMessage(&msg, NULL, 0, 0, PM_REMOVE)) {
    TranslateMessage(&msg);
    DispatchMessage(&msg);
}
```